# Decision guide: taking project access away from a Claude Enterprise group

On Claude Enterprise plans, a project shared with a group is available to everyone in that group, and access tracks membership as it changes. Several admin actions reduce that access, each with a different reach.

**One person should lose access.** Click the group in Organization settings > Groups to open its edit form and remove the member. For a group synced through SCIM, change the membership in your identity provider.

**No new shares should arrive.** Turn off "Share resources with this group" under Visibility settings. Projects that were already shared remain shared. To change settings on many groups together, select their checkboxes and click "Edit settings."

**Existing shares should end.** In the edit form, under Visibility settings, select "Remove this group's access to all [number] projects," then save the group. Members can still share with the group afterward. The removal runs in the background and can take several minutes or longer when the group has more than 1000 shared projects.

**Old and new shares should both stop.** Combine the two previous actions, because neither one does the other's work.

**The group is no longer needed.** Click the menu button to the right of the group and select "Delete." The group loses its shared projects, and its members lose those projects unless they have access another way. Nobody is removed from the organization, and the custom roles that were assigned to the group are not affected. Groups synced through SCIM can't be deleted in Claude.